**Splitting a session's tokens among three runs**

When one Claude Managed Agents session (beta) has executed three workflows, attributing tokens to each starts from the full thread list. Fetch every page by sending `next_page` back as `page` until it's missing or `null` (`None` in Python). Don't drop `terminated` threads, as those archived entries hold a finished run's numbers, but ignore threads lacking `usage`. Then sum the token counts in `usage`, grouped by each thread's `workflow_run_id` (`workflowRunId` in Java, `WorkflowRunID` in C# and Go).